**Q: Our request builder only appends messages, yet thinking blocks on Claude Fable 5.2 still fail the preserved-thinking check. Where else could the edit come from?**

The Claude API check compares `system`, `tools` and `messages` against what produced each `thinking` block, and the request builder is only one place that alters them. Inspect these as well:

- compaction or truncation
- reminder or context injection
- media handling
- persistence and resume, meaning anything that re-reads the conversation from a store and re-renders it
- process restart and deploy
- plugin or MCP connection
- sub-agent transcripts
- model switching

Any of these can change one of the three parts between two requests of a conversation. A plugin that connects midway, for example, grows the tool list even though your message code never edited anything.